**Which usage lowers the credit balance**

Not all activity in Claude for Government reduces the credit held in a tenant's billing account, the funding pool an organization is linked to. Some usage is already paid for through the price of the seat and leaves the balance untouched; that is usage on Anthropic-managed seat tiers. The usage that comes straight out of the account's dollar balance is usage on self-managed seat tiers.